The guide "Deploying AI from pilot to production," written by Anthropic with Accenture and introduced on September 14, 2026, includes a transition blueprint. The blueprint lays out three things for an enterprise AI program moving from pilot to production: what to decide, when to decide it, and who needs to own each decision.